After a sales deck came across as condescending, the head of communications at a security vendor wants a way to describe her company's personality that also marks where each trait goes too far. The brand-voice-enforcement skill in Tribe AI's Brand Voice plugin for Claude Cowork has a format for this: the "We Are / We Are Not" table, which it treats as the anchor of brand voice. The table defines personality in paired attributes. Each row states what the brand is and, beside it, the boundary the brand should never cross. One row from the plugin's illustrative table fits her problem: "Confident" (we know our product and stand behind it) is paired with "Arrogant" (we never talk down to prospects or dismiss alternatives). The pairing keeps the trait and names the failure to avoid.